Lovable's chat mode is the part of the Lovable app building platform where users plan projects before creating them. Claude has a specific role in this mode: Lovable's Claude Marketplace listing states that "Claude brings reasoning to Lovable's chat mode". Lovable itself is a platform for building full-stack apps and websites through conversation, and chat mode covers the planning that precedes the building.